The owner of a catering business wants her Slack assistant to carry knowledge from one conversation to the next, so that Monday's notes are still useful on Thursday.

In the Slack × Claude Managed Agents quickstart from anthropics/claude-quickstarts, a mention creates a Managed Agents session, and cross-session persistence comes from a memory store. Adding one takes three steps.

First, add a file at `memory_stores/<name>.yaml`. Second, apply it with the `ant` CLI, naming whichever directories exist:

```bash
ant apply --yes agents environments memory_stores
```

This creates the store and records its ID in `claude-lock.json`. Third, pass the store on `sessions.create`, using that ID:

```
resources: [{type: "memory_store", ...}]
```

The ID is read in `src/resources.ts` the way the agent's is, and the exact shape comes from the `/claude-api` skill's `shared/managed-agents-*.md` docs.